**Briefing for legal teams: questions about use-case-triage**

*What does it deliver?* The use-case-triage skill, found in the ai-governance-legal plugin of Anthropic's claude-for-legal GitHub repository, measures a proposed AI use case against the team's registry of use cases. The verdict is approved, conditional or not approved. Required conditions and next steps come with it, as do flags for handoffs to privacy or product counsel across plugins.

*Does it perform the in-depth analysis?* No. In its own words it is "a gateway, not a destination." Triage classifies, flags requirements and routes, and the deep work falls to the aia-generation skill.

*What should a requester be ready to explain?* The first step is understanding the proposal, and a vague description draws five questions. The requester is asked what the AI does, whether that is generating content, making a decision, surfacing recommendations or automating a task. A second question covers who or what it acts on: employees, customers, third parties or internal data only. The remaining three ask whether a human reviews the output before anything happens, which vendor or tool is proposed, and whether the use is internal-only or touches customers or other external parties. The skill's instruction is to get specific enough to classify accurately.

*How are separate matters kept apart?* This applies only to teams that have enabled matter workspaces. With a matter active, the skill has Claude load that matter's `matter.md` for matter-specific context and overrides, then save outputs in the matter's folder:

```
~/.claude/plugins/config/claude-for-legal/ai-governance-legal/matters/<matter-slug>/
```

Files belonging to a different matter are off limits. The skill tells Claude never to read them unless the `Cross-matter context` setting is `on`.